**`ant beta:vaults:credentials create` for a `wag` credential**

The `ant` CLI command below adds a `wag` credential, used for workload authorization grants (beta) in self-hosted Claude Managed Agents, to a vault. Supply `auth` through the `--auth` flag, since some `ant` releases drop `scope` from standard input and report no error. List both betas in `--beta`, because that flag replaces the default beta.

```bash
ant beta:vaults:credentials create \
  --vault-id vlt_011CZkZDLs7fYzm3hXhGLUvx \
  --display-name Tickets \
  --beta managed-agents-2026-04-01,self-hosted-2026-12-01 \
  --auth '{type: wag, mcp_server_url: "https://mcp.example.com/tickets", scope: "tickets:read"}'
```